**Changing the page size when listing RBAC Groups**

A page size of 20 applies when a Claude Enterprise organization lists its RBAC Groups through `GET /v1/organizations/rbac_groups` on the Claude API and asks for nothing else. Any size from 1 up to 1000 items can be requested instead, and the optional query parameter that controls it is `limit`. Only Claude Enterprise organizations can use the RBAC Groups API. The largest allowed page looks like this:

```bash
curl "https://api.anthropic.com/v1/organizations/rbac_groups?limit=1000" \
    -H 'anthropic-version: 2026-10-21' \
    -H "Authorization: Bearer $ANTHROPIC_API_KEY"
```